**Putting the remote components on a host in advance**

A Code session that runs over SSH from Claude Desktop on third-party (3P) depends on two things on the host: a remote server and the Claude Code engine. In the deploy step of a session, Claude Desktop places them under `~/.claude/remote/` in the SSH user's home directory. Administrators who want the software on their hosts beforehand can preinstall the remote server and Claude Code there and keep both current. The SSH remote sessions feature starts with Claude Desktop 1.40609.0.